The macro-evidence skill is one of three skills in the FXMacroData plugin for Claude. It researches macro releases, currency drivers, policy curves and positioning, and it does so with FXMacroData tools and explicit source evidence. The plugin's marketplace listing names three uses for the skill: macro briefs, release context and comparative currency research.